Prompt caching's two lifetimes on Claude Platform, the default 5-minute cache and the 1-hour cache, do not suit the Message Batches API equally well. The lifetime, or TTL, is the minimum time that a cached prompt prefix stays available for reuse. For batches, the 1-hour cache can improve cache hits and is typically the better choice. The reason is timing: it is common for batch requests to take between 5 minutes and 1 hour to complete. Even with the longer TTL, cache hits for batch requests are best-effort.